**A new tool runner or an empty request: two ways to resume on a thread**

Creating a new tool runner on a thread continues a turn that paused there, and sending a request that contains no messages does the same. In both cases the application's code leaves the resumption token alone, because the SDK attaches it. The component that does this work for the Resumable Messages beta is the Claude SDK's thread helper, so these two options apply to turns resumed on that helper.